# Glossary: Claude Tag Bundle Credentials

These terms belong to the credential part of the Claude Tag API.

**Availability.** The Claude Tag API is in beta and open only to Claude Enterprise organizations. Its beta header value is `experimental-claude-tag-2026-10-21`.

**Enterprise Admin API key.** This key authenticates calls to a Bundle's credential endpoints. It travels together with the Claude Tag API headers.

**Bundle credential.** This object belongs to one Bundle and holds a secret, the settings for using it, and the hosts that get it. Its `type` is always `bundle_credential`; Java SDK code reads that field with `_type()`.

**`id` and `bundle_id`.** The first identifies the credential and begins with `apc_`. The second identifies the Bundle that the credential belongs to.

**`read_only`.** A value of `true` in this boolean marks a read-only credential.

**`auth`.** Every request that adds a credential must include this object, which carries the secret and settings for a single credential type.

**Credential type.** The name in `auth.type` selects the type, and the type's own fields go next to `type` inside `auth`. The API can add, update and delete four types: `bearer`, `basic`, `gcp_service_account_key` and `oauth2_jwt_bearer`.

**`created_at` and `updated_at`.** Both are RFC 3339 timestamps. One records when the credential was added, and the other records its last change.

**`last_used_at`.** This third RFC 3339 timestamp reports when the credential was last used. A credential that has never been used shows `null`, which the Python and Rust SDKs present as `None`, Ruby as `nil`, Java as `Optional.empty()` and Go as `time.Time{}`. The value can trail behind real activity, so the most recent use may be missing from it.